An applicant to a New Zealand community grant funder may need to know who is eligible, what and where the funder funds, how much is typical, which documents are required, what priorities and language the funder prefers, and which common mistakes lead to a declined application. All of those points are stored for every funder in Community Funding NZ, the Claude marketplace plugin from All Too Human. Coverage is narrower for two other items: the real application form questions are there in many cases, and opening and closing dates for funding rounds appear only where the company has them.